A tester reports in Slack that the checkout page drops discount codes. Backend engineer Mateo is deep in another release, so the report sits in the thread with a few eye emojis and no owner.

Mateo can mention `@Claude` in that thread and hand the bug to Claude Tag, which is Claude in Slack. In its "Fix bugs" use case for engineering, Claude reproduces the bug, opens a draft pull request (PR), and follows continuous integration (CI) until it is green. This needs a GitHub connection, meaning an admin has linked GitHub for the channel. Datadog and Sentry connections are optional for this use case. If Mateo is unsure whether GitHub is available, he can post `@Claude what can you access from this channel?`, and an admin can add the connection if it is missing.